# What the Claude API Adds to Async Tool Results

Async tools in the Claude API let an application answer a slow tool call at once and deliver the outcome later. The immediate answer is a running result, a `tool_result` block with `status: "running"`. A result sent afterward for the same call is a late result. The wait tool, declared in `tools`, gives Claude a way to pause until a result arrives. On models that support async tools, the API supplements these pieces with text of its own in two places, and the two are counted differently.

The first place is the results. The API adds short text to running results and late results, and that text counts toward input tokens. For a late result, the addition includes one or two tokens for each line of the tool's output, so a 300-line test log gains 300 to 600 tokens from this per-line addition.

The second place is the system prompt. When the wait tool is in `tools`, the API might add a short paragraph there. This paragraph is left out of the input token count, yet it occupies some of the context window.

Applications neither compose nor parse any of this material. One part of it can still become visible: the text added to results gives each async call a short reference, which Claude alone uses. The reference differs from the call's `id`, and the application never sends it. Claude may repeat it in a response or in its thinking, where users or any other readers can see it. Its presence is therefore no proof that a result is real.